The Lumin plugin for Claude, which handles contracts and e-signatures from a Claude chat, gives Claude several ways to prepare and send documents once it is connected. Claude can draft contracts, and it can generate documents from the templates that the user has in Lumin. It can also send signature requests, and each request can carry a signing order and a due date.